Couriers at a flower delivery startup have lost their Claude-based routing helper, because its private connection to internal tools was shut down and archived after a suspected intrusion. The developer needs to know what stands between now and restored service.

Three steps remain in the breach response for an MCP tunnel on Claude Platform (research preview):

1. Report the suspected compromise to Anthropic support.
2. Re-provision a fresh tunnel, and rotate any OAuth tokens that the affected MCP servers issued. Archiving invalidated the old tunnel token, and these downstream credentials get their own rotation.
3. Inspect the logs covering the window of suspected compromise from three places: the proxy, cloudflared and the MCP servers.

The order of the last step matters. The log inspection comes before the new tunnel is brought online, so the developer can provision the replacement but holds off on starting service until the review is finished.